**Q: Does the Anthropic Ruby client have HTTP middleware? Last time I looked, in early June 2026, it didn't. I'm also after the newer code execution and web fetch tool versions.**

It gained middleware shortly after you looked. Version 1.49.0 of the Anthropic Ruby SDK, released on 2026-06-18, added HTTP middleware to the client. The same release added support for the `code_execution_20260120` tool.

The web fetch update came eleven days later: version 1.51.0 (2026-06-29) added support for the 20260318 web fetch tool. Middleware and `code_execution_20260120` need 1.49.0 or later, and upgrading to 1.51.0 or later covers all three items you listed.